Building a Zoom meeting bot on Linux involves two sets of tasks, and the Meeting SDK Bot (Linux) guide in the Zoom plugin for Claude requires one skill for each. Joining the meeting, controlling recording and reaching raw media fall to `zoom-meeting-sdk` (Linux). Looking up the meeting schedule and retrieving the OBF ("on behalf of") token fall to `zoom-rest-api`.